# Pull request description: switch the support agent from regex to BM25 tool search

**Summary.** This change swaps the tool search variant in our Claude API integration, which uses the Anthropic Python SDK. Tool search lets Claude look through our tool catalog and load only the definitions it needs. Both variants work on Claude 4.5 and later models.

**The entry in `tools`**

```python
# before
{"type": "tool_search_tool_regex_20251119", "name": "tool_search_tool_regex"}

# after
{"type": "tool_search_tool_bm25_20251119", "name": "tool_search_tool_bm25"}
```

Both keys change together. The `type` carries the `20251119` date, and the `name` has no date. The entry still has no `defer_loading` key, because the search tool itself must never be marked `defer_loading: true`.

**What changes for our metrics code.** Claude's search arrives in a `server_tool_use` block, and its `input` has a different field per variant. Under regex, Claude wrote a Python `re.search()` pattern of at most 200 characters into `pattern`. Under BM25, it writes a natural language query of at most 500 characters into `query`. The helper now reads both fields so that it can still parse stored regex conversations:

```python
def describe_search(block: dict) -> tuple:
    search = block["input"]
    text = search.get("pattern") or search.get("query")
    return text, search.get("limit", 5)
```

The fallback of 5 mirrors the API default. `limit` is optional, and when Claude includes it, it is an integer from 1 to 10,000 that caps how many matching tools the search returns.

**What stays the same.** No tool definitions are edited here. Regex and BM25 search the same four things: tool names, tool descriptions, argument names and argument descriptions. The text we already wrote for arguments remains searchable after the switch.

**Reviewer notes.** Please widen the metrics column that stores search text from 200 to 500 characters before merging.